A teammate invited by a fellow member of a Claude Team or Enterprise organization may not receive anything at first. By default, a member-to-member invite waits for an admin's review and goes out only once approved, which is the "Approve one-by-one" behavior. Organizations that want such invites delivered at once, so the invitee can join without delay, choose "Approve automatically." Both choices belong to the organization's new member approval setting.